A competitive sales system for 20 sales representatives was built independently to 90% completion by a bank's SVP of investor relations who had no prior coding experience. Only then did he need help, which was minimal and concerned the final integrations. Anthropic's customer story gives this as an example of a business professional using Spring.new, which runs Claude on Google Cloud's Vertex AI.